At the start of term, a university IT technician named Aoife wants to see which Zoom groups already exist and then add one for a new department.

Both steps use the same path in the Zoom SCIM2 API, Zoom's API for users and groups. The Zoom Plugin's SCIM2 reference in Anthropic's knowledge-work-plugins repository lists them like this:

```
GET  /scim2/Groups   List groups      groupSCIM2List
POST /scim2/Groups   Create a group   groupScim2Create
```

The last column is the operation ID, the name that identifies each operation in the reference. Aoife sends the GET request first to list the groups, then a POST to `/scim2/Groups` to create the new one. The two IDs are capitalized differently: the list operation is `groupSCIM2List`, while the create operation is spelled `groupScim2Create`.